Jotform App Builder, a connector for building no-code apps in Claude, has its uses sorted into four kinds of task on its marketplace listing. The first is creating apps with natural language, and the second is customizing existing apps. Managing users, data and workflows is the third. The fourth is configuring and publishing apps. Each of the four comes with one sample prompt.